**The `/api/ds/query` response in Grafana**

Grafana's `POST /api/ds/query` returns Grafana data frames, grouped under the `refId` that identifies each query in the request. The grafana-api skill reference in Anthropic's claude-tag-plugins repository gives this shape:

```
{"results": {"<refId>": {"frames": [{"schema": {...}, "data": {"values": [[...], [...]]}}]}}}
```

On error, `results.<refId>.error` and `results.<refId>.errorSource` are set, and `frames` is empty.